**Q: PRM returns an auth server with a path. Which URLs does Claude.ai check, and in what order?**

A: There are three. A draft announcement in Anthropic's anthropics/claude-ai-mcp repository, for a deprecation effective January 8, 2026, uses the example of a Model Context Protocol (MCP) server whose Protected Resource Metadata (PRM) returns the `authorization_servers` value `https://auth.example.com/oauth/tenant42`. It lists the discovery URLs in this order:

```
1. https://auth.example.com/.well-known/oauth-authorization-server/oauth/tenant42
2. https://auth.example.com/.well-known/openid-configuration/oauth/tenant42
3. https://auth.example.com/oauth/tenant42/.well-known/openid-configuration
```

In the first two, the path `/oauth/tenant42` follows the well-known segment. In the third, the path comes first and `/.well-known/openid-configuration` follows it. All three are built from the PRM-provided authorization server URL rather than the MCP server's own address.